With caching already on, a camera-gear marketplace still pays more per support conversation than its margin allows. The agent uses Claude Opus 5 with default settings, and the developer wants to know which two knobs to try first.

Effort level and model choice are the candidates. Anthropic's first search with the Claude API skill's `hillclimb` command, run on tau2-bench retail on September 6, 2026, began at $0.142 USD per task and 76.0% passed on Claude Opus 5 at default effort. Two kept steps produced the savings:

1. Effort set to `low` on Claude Opus 5: $0.119 USD, 17% cheaper. Usage data confirmed the cause, with output tokens down 34% and calls flat.
2. A switch to Claude Sonnet 5 at `low`: $0.055 USD, 61% cheaper than the start, with 75.4% passed.

Both models are earlier versions, and the scores come from 57 held-out tasks.